Two open network routes keep sandboxes from starting after a Kubernetes upgrade of self-hosted Claude Managed Agents from 0.16.0 or earlier: access to node-level DNS, with NodeLocal DNSCache as one example, and internet access over IPv6. Find and close such routes by performing the startup checks on your own. This concerns deployments whose `egress.mode` is `gateway` or `closed`.